Example statement (2) in the NIH/FDA clinical trial protocol template, which Anthropic's clinical-trial-protocol skill includes, cites International Conference on Harmonisation Good Clinical Practice (ICH GCP), applicable US Code of Federal Regulations (CFR), and the Terms and Conditions of Award of the specified NIH Institute or Center. Its Principal Investigator assures that no protocol deviation or change takes place without prior agreement from the Investigational New Drug (IND) or Investigational Device Exemption (IDE) sponsor and the funding agency, plus documented Institutional Review Board approval. The exception is a change necessary to eliminate an immediate hazard to trial participants.